A per-customer credential in Claude Platform Linked billing (beta) is an OAuth access token limited to billing a single customer. It suits code that calls Claude for that customer while sitting outside your full control; an agent's sandbox and a single-tenant deployment are typical cases. Should that code have a bug or leak the token, no other customer can be charged. The credential is unnecessary when your own back end sends every customer-billed request. In that design, bill customers as your operator service account.